Tomasz writes a newsletter on open-source governance and is comparing projects by one test: can a single person stop or force a decision, or does everything take a group? He has reached the Model Context Protocol (MCP).

For MCP, the rule is set out in SEP-2148, the MCP Contributor Ladder, a Specification Enhancement Proposal created 2026-01-15 with Final status. It gives the Lead Maintainer, the role with ultimate authority over direction and governance, three privileges. Where Core Maintainers need multiple approvals, a Lead Maintainer can act alone. A Lead Maintainer can veto any decision. A Lead Maintainer can also appoint a successor. In Tomasz's table, MCP goes in the column for projects where one person may act singly. He should date the entry, since a Final SEP records the design as accepted and omits later changes.